Two requests go out for every workout plan in a fitness-coaching app: a streamed one so the athlete sees text appear, and an ordinary one so the server has a whole reply to store. The developer dislikes the duplication, and the stored plan is not even the reply that the athlete watched.

In the Claude API Rust SDK, `accumulate()` removes the need for the second call. Its purpose is to make a stream assemble the final message in addition to yielding events, so a single streamed request supplies both the incremental text and the complete message.

```rust
let mut stream = client.messages().create_stream(params).accumulate().await?;
while let Some(event) = stream.try_next().await? {
    if let Some(text) = event.text_delta() {
        print!("{text}");
    }
}
let message = stream.final_message().await?;
```

The loop feeds the athlete's view, and `message` is what the server stores. `accumulate()` has to be called before `.await`.